"Check manually" is a message that a control can show in the Claude Enterprise security center. It means the setting is managed outside Claude's admin settings, for example in a device management tool or in Claude Code managed settings, so the security center can't read it. The alternative for such a control is to attest to it, meaning a person confirms and records its state.